The monitor step keeps a deployed Agent Skill for Claude under observation. It involves tracking usage patterns, collecting feedback from users, and rerunning evaluations periodically to detect drift or regressions as workflows and models evolve. One limitation shapes the tracking: usage analytics are not currently available through the Skills API. The organization implements application-level logging to record which Skills are included in requests.